Before it authenticates or joins a meeting, a Zoom Meeting SDK for Linux program starts the SDK. In the Zoom plugin's example, the file includes `zoom_sdk.h` and declares `USING_ZOOM_SDK_NAMESPACE`. It gives both `strWebDomain` and `strSupportUrl` the value "https://zoom.us", picks `LANGUAGE_English` for `emLanguageID`, and sets `enableLogByDefault` and `enableGenerateDump` to true. Those fields belong to an `InitParam`, which is passed to `InitSDK`. An `SDKError` result other than `SDKERR_SUCCESS` is reported as an error:

```cpp
err = InitSDK(initParam);
if (err != SDKERR_SUCCESS) {
    std::cerr << "Init meetingSdk:error" << std::endl;
}
```